Lucía has just finished a family cookbook with Claude. Some recipes came together in one exchange and others took many, and she wants to understand why before she starts her next project.

Claude Academy's AI Fluency course recommends a short reflection after running Description-Discernment loops, the cycle of describing a need, evaluating Claude's response, refining and adding one's own judgment. It poses three questions. First, what patterns appeared in the types of descriptions that led to the best outcomes? Second, which required more effort, Description or Discernment, and why? Third, how did the actual execution compare with the initial plan, and what adjustments were made along the way? Lucía can reread her conversation with her original plan beside it and write a few lines in answer to each.